**`prefix_mismatch_behavior: "error"` and unreadable blocks**

`prefix_mismatch_behavior: "error"` is the preserved-thinking mode on the Claude API that makes edits loud, where an edit is a change to the conversation before a replayed `thinking` block. Its reach ends there. Model switches go through a separate test, the model check, which has no error setting. As of 2026-09-03, a `thinking` block that the current model cannot read is therefore dropped instead of rejected, even with `"error"` selected.